**Q: Our reviewers click approve or reject on agent tool calls. How do I get that decision back into a paused Claude Managed Agents session from PHP?**

Send a tool confirmation through the same beta `events->send()` method that carries user messages in the Anthropic PHP SDK:

```php
use Anthropic\Beta\Sessions\Events\ManagedAgentsUserToolConfirmationEventParams;

$client->beta->sessions->events->send(
    $session->id,
    events: [
        ManagedAgentsUserToolConfirmationEventParams::with(
            result: approve($event) ? 'allow' : 'deny',
            toolUseID: $event->id,
        ),
    ],
);
```

Here `$event` is the paused tool-use event. You write `approve()` yourself, and it either asks a person, as your reviewers' screen does, or applies a rule of your own. For unattended runs, the answer should be `deny`. This form needs PHP SDK 1.0.0 or later, because earlier versions require a `type:` argument on most `::with()` calls.